What a vendor must link in order to offer end customers zero data retention (ZDR) with Claude depends on the cloud platform. On Microsoft Foundry it is the Foundry organization, and the request goes to the vendor's account team. Amazon Bedrock calls for linked AWS accounts, while Claude Models on Google Cloud (Google managed) calls for linked Google Cloud projects. For those last two, undoing a link isn't something the vendor can do on its own.